Which models can a member of a Claude for Government organization use, and how much? That is set by the member's seat tier. What the same person is allowed to manage in the organization is a different matter, and it is set by their role. An owner who wants to change someone's model access therefore looks at the seat tier, not the role.